**Reaching a running Claude Code session from claude.ai**

*Question:* How do I expose my current Claude Code session to claude.ai? I tried a command someone gave me and only got a message about a subscription.

*Answer:* The command is `/remote-control`, with the short alias `/rc`. It makes the session you are in available for Remote Control from claude.ai.

```
/rc
```

The message you describe is what appears when you run it while signed out. In that state Claude Code prints that Remote Control requires a claude.ai subscription and tells you how to sign in. Follow those instructions with an account that has a claude.ai subscription, then run `/remote-control` again.